"Needs approval" is a limit that an organization can place on a connector tool in claude.ai. Claude Desktop v5.11492.0 (2026-11-12) made local, SSH and WSL sessions in the Code tab ask before using such a tool, in every permission mode. Scheduled runs were excepted. Outside Auto and plan mode, the prompt can offer "Allow for this session". Third-party deployments did not get this change.